A travel booking company runs the same itinerary assistant through several cloud providers. Its developer wants to know whether the shortest prompt that Claude can store and reuse is the same everywhere, so that one configuration table can serve every deployment.

Prompt caching defines a minimum cacheable prompt length per model, such as 512 tokens for Claude Opus 5.6. These minimums apply wherever the model is available on the Claude API, Claude Platform on AWS, Claude Models on Google Cloud (Google managed) and Claude in Microsoft Foundry, so one table covers those four. Amazon Bedrock (`bedrock-mantle`) needs its own entry, because AWS operates it. For the minimums, the failure behavior and the usage field names on Amazon Bedrock, the developer should consult the Bedrock prompt caching documentation at https://docs.aws.amazon.com/bedrock/latest/userguide/prompt-caching.html.